Ines uses Claude Code for quick documentation fixes and keeps this in her settings file:

```json
{
    "model": "haiku"
}
```

She reopened an older session with `claude --resume`, ran `/status`, and saw a newer Haiku than the one she remembered.

This is one of the exceptions to the rule that resumed sessions keep their saved model. When the `model` setting is the `haiku` alias and the session was saved on a Haiku or Sonnet model, Claude Code follows its model priority order instead. Once `haiku` resolves to Haiku 5.5, for example, a session saved on Haiku 4.5 resumes on Haiku 5.5.

A parallel exception covers `opusplan`, the mode that uses `opus` during plan mode and `sonnet` for execution. With that setting, a session saved on an Opus or Sonnet model also follows the priority order. Passing `--model` or setting `ANTHROPIC_MODEL` lets Ines choose the model on resume.